Keeping the workspace ID out of Go source code is possible with Claude Platform on AWS, because the Anthropic Go SDK can take it from the environment:

```bash
export ANTHROPIC_AWS_WORKSPACE_ID="your-workspace-id"
```

Setting it in code works too, through the `WorkspaceID` field of an `anthropicaws.ClientConfig`. That config value and a context go to the constructor, `anthropicaws.NewClient(ctx, cfg)`. Note that this Go integration is in beta.